**I already chat with Claude every day, so I figure I'm getting all the time savings there are. What does "working agentically" add?**

A chat has a built-in limit. You direct every step, so the AI saves you time only while you are there. Claude Academy's AI Fluency for Scientists (beta) course contrasts this with working agentically, which means handing over a whole workflow and knowing whether you can trust the result. In the course section called "Learn to work agentically," you finish with a tested skill that does part of your work the way you would, along with an agent that reports on your field every week.